**DataCamp plugin: content lookup tools**

The DataCamp plugin for Claude lists a set of content lookup tools on its marketplace page. Each name begins with `get_` and ends with a type of DataCamp content. They include:

```
get_course
get_exercise
get_blog
get_certification
get_cheat_sheet
get_code_along
get_competition
```

Going by these names, the tools cover courses, exercises, blogs, certifications, cheat sheets, code-alongs, and competitions.